**My extracted PDF text is full of odd spacing and stray page numbers. What cleanup should I do before sending it to Claude?**

A small regex pass is what the Claude Cookbook summarization guide applies in its Python `clean_text` function. The first substitution collapses every run of whitespace into a single space, the second targets page numbers that sit alone on a line, and `strip()` removes leading and trailing whitespace from the result.

```python
import re

def clean_text(text):
    # Remove extra whitespace
    text = re.sub(r"\s+", " ", text)
    # Remove page numbers
    text = re.sub(r"\n\s*\d+\s*\n", "\n", text)
    return text.strip()
```

It runs after text extraction with `pypdf` and before the text is truncated to fit the token limit.